**Saving and reloading git state between Claude Code status line runs**

Three values survive between invocations of a caching Claude Code status line script: the branch name, the staged file count and the modified file count. Bash recovers them with `IFS='|' read -r BRANCH STAGED MODIFIED < "$CACHE_FILE"`, while Python and Node.js call `split('|')` on the file's contents. When the directory is not a git repository, all three are left empty and the file holds `||`; a failed git command produces the same content in Python and Node.js. The format is one line, `branch|staged|modified`. In Python:

```python
with open(CACHE_FILE) as f:
    branch, staged, modified = f.read().strip().split('|')
```